When a piano teacher's practice-log assistant tries to remove a note that is already gone, the app sends back an empty string. Nothing in that reply tells the assistant that the operation failed.

The app implements Claude's memory tool, where Claude requests file operations and the application returns each outcome in a `tool_result` block. A failure is reported by setting `is_error` to `true` on that block and putting the message in `content`:

```json
{
  "type": "tool_result",
  "tool_use_id": "toolu_01C4D5E6F7G8H9I0J1K2L3M4",
  "content": "Error: The path /memories/notes.txt does not exist",
  "is_error": true
}
```

The flag marks the result as an error, and the text says what went wrong. For a `delete` on a missing file or directory, the documented wording is `"Error: The path {path} does not exist"`, with the requested path filled in, as above.